**Q: I've enabled MCP events in Claude Code. Is there a config file where I list the events I want?**

You subscribe by talking to Claude in the session. MCP events are a public beta in Claude Code v2.1.345 or later, turned on with `CLAUDE_CODE_EXPERIMENTAL_MCP_EVENTS=1`. Once they're on:

1. Ask Claude which MCP events it can subscribe to.
2. Name the one you want, for example:

```
Subscribe to build.finished for the main branch
```

3. Approve the permission prompt.

After that, Claude starts working when the event arrives. It can act with your current permissions while you're away, and an event may contain prompt-injection text, so pick events only from servers you trust.